**Third-party deposition subpoena**

The third-party deposition subpoena is one of five types recognized by the `subpoena-triage` skill in the litigation-legal plugin of Anthropic's claude-for-legal repository. Under the skill's description, someone wants an employee of the company to testify. The issues it raises are scope, relevance and burden. A motion to quash the subpoena is possible, and the skill states that preparation of the witness is required.